**Turning approved suggestions into prompt text**

Once a reviewer has approved a suggestion or written a comment, a prompt is produced that begins "Please update [DOCUMENT] with the following changes:". Until then, only a placeholder appears. Approved items sit beneath the heading "## Approved Improvements", each written as a bold line reference and the suggestion, with any trimmed comment appended after "→ User note:".

```javascript
prompt += `**${s.lineRef}:** ${s.suggestion}`;
if (s.userComment?.trim()) {
  prompt += `\n  → User note: ${s.userComment.trim()}`;
}
```

The function responsible is `updatePrompt()`, from the document-critique template in Anthropic's playground plugin.